After a complaint arrives from a warehouse team, a company's employment counsel needs to start a file, keep adding interview notes to it, and later brief leadership. The complaint also shows that a workplace policy needs writing, and staff work in several states.

The `employment-legal` plugin in Anthropic's Claude for Legal provides one agent for each job. Investigation Lead opens, tracks, adds to and summarizes internal investigation matters:

```
/employment-legal:investigation-open
```

Policy Drafter writes employment policies and adds state supplements where the law differs:

```
/employment-legal:policy-drafting
```

The supplements handle the states whose law departs from the main policy text. Counsel reviews the summary and the policy before using either, because these plugins produce drafts for attorney review and not legal advice.